# Choosing a host for testing an MCP App

Starting the server for an MCP App does not put anything on screen. The UI appears only inside an MCP host, an application that connects to the Model Context Protocol server and supports MCP Apps. Two routes are compared here: Claude, and a test host called basic-host.

| | Claude (web) or Claude Desktop | basic-host |
| - | - | - |
| What it is | Anthropic's Claude apps, both with MCP Apps support | A development test host in the `modelcontextprotocol/ext-apps` repository |
| Reaching a local server | The server must be exposed to the internet, for example with `cloudflared` | It can be given a `localhost` URL |
| How the server is attached | As a custom connector | Through the `SERVERS` environment variable |

**Pick basic-host when you want to call a tool directly and check the result.** Its interface is simple: you select a tool and call it, the host fetches the UI resource and renders it in a sandboxed iframe, and you interact with the app to confirm that tool calls work. Setup on macOS or Linux:

```bash
git clone https://github.com/modelcontextprotocol/ext-apps.git
cd ext-apps/examples/basic-host
npm install
npm start
```

The test interface is then at `http://localhost:8080`.

**Pick Claude when you want to see the app in claude.ai or Claude Desktop.** Plan for the extra step of tunneling traffic to your machine during local development. Custom connectors are offered on all Claude plans, but a Free account may have only one.